Priya administers a university research lab where six people share one Windows workstation, only one of them signed in today. She wants to replace the standard Claude Desktop on third-party (3P) package with the offline package of the same version, and is tempted to check only the current user's files.

On each device, before removing the package, she must look in every profile, including those of users who aren't signed in, from the system account or an elevated session. She is looking for:

```
C:\Users\<user>\AppData\Local\Packages\Claude_pzs8sxrjxfjjc\LocalCache\Local\Claude-3p
C:\Users\<user>\AppData\Local\Packages\Claude_pzs8sxrjxfjjc\LocalCache\Roaming\Claude-3p
```

One match for one user is enough to stop. The `Claude_pzs8sxrjxfjjc` folder can hold conversations and settings of Claude Desktop on 3P, and Windows can delete it after removal. In that case she leaves the package installed and contacts her Anthropic representative.